A graduate student in finance is writing a seminar paper and needs investment commentary that he can cite and date. He has two questions about searching Franklin Templeton's published views through Claude: whether he can trace an answer to its origin, and how far back the material goes.

The Claude marketplace listing for the Franklin Templeton Funds and Insights connector addresses both. It says that responses provide available source links, dates and disclosures, so he can follow a link and note the date where these are available. It also says that coverage of insights, meaning Franklin Templeton's published investment insights, is currently focused on the last three months.

That window shapes his plan. The connector suits the part of his paper on recent commentary, while for views from several years ago he should expect to look elsewhere.